`SDK/x64/h/meeting_service_components/` is the directory that holds the feature headers of the Zoom Windows Meeting SDK, according to the Zoom plugin's guide in anthropics/knowledge-work-plugins. Files there follow the naming pattern `meeting_[feature]_interface.h`, where `[feature]` stands for the name of the feature. The guide gives `meeting_audio_interface.h` and `meeting_chat_interface.h` as examples. Finding the right header is the first step in its recipe for implementing a feature.